The sandbox-per-session pattern for self-hosted sandboxes in Claude Managed Agents (beta) has a placement rule for custom tools, the tools that your own code runs: the SDK worker goes inside the sandbox. That worker is `EnvironmentWorker`, available only in the Python, TypeScript and Go SDKs. The `ant` CLI worker is not a substitute here, because it cannot register a custom tool implementation.